The report that Andre built for a 3,000-person insurer lists Claude's Slack costs per employee, but his script makes one request and stops, and he isn't sure that he has everyone.

The cost endpoint of the Analytics API, `/v1/organizations/analytics/cost`, returns results in pages. It is a beta endpoint for organizations on a Claude Enterprise plan. Andre's script should look at `has_more` in each response. When it is `true`, rows remain, and the script sends the same request again with the response's `next_page` value supplied as the `page` parameter. It keeps doing so until it has every row.

Each repeated request still needs the `anthropic-beta: analytics-usage-cost-2026-08-24` header and the API key with the `read:analytics` scope. With that loop in place, the Claude Tag rows grouped by `claude_tag_user_id` no longer end at the first page.